Three requests reach Marta, the Slack administrator at a publishing house, in one week. An editor wants Claude switched on in her channel once a manager signs off. A developer wants the setup tracked like code. The operations director asks what applies in each channel and why.

Anthropic names exactly these three uses for the Claude Tag API, which is in beta for Claude Enterprise and manages Claude Tag's Slack settings from an organization's own systems. First, an approval workflow can turn Claude on channel by channel, which suits the editor. Second, the Claude Tag configuration can be kept in version control, as the developer wants. Third, an organization can audit what applies in every Slack channel, including where each setting comes from, which answers the director.

Marta would build these on the `/v1/organizations/claude_tag/` endpoints, which read and change settings on channels and workspaces.